Export memory is the Claude setting that downloads memory as a .zip of Markdown files. On the web or Claude Desktop, go to Settings > Your Claude and select "Export" next to Export memory. The option doesn't appear if memory is off or if data export is blocked. On Team and Enterprise plans, users see it only when "Allow members to export their own data" is on for their organization, and owners don't see it.